"Do I have to remember a command every time?" asked Tomás, a freelance web developer who had just added Anthropic's Engineering plugin from anthropics/knowledge-work-plugins. He usually just describes what he needs in ordinary words.

The description of the plugin's code-review skill lists what triggers it, and ordinary phrases are included. It names a pull request (PR) URL or a diff, and phrases such as "review this before I merge" or "is this code safe?". It also names the activity of checking a change for N+1 queries, injection risks, missing edge cases or error handling gaps.

So when Tomás finishes a contact form for a client, he can paste the diff and write "is this code safe?", which matches a trigger in the description. The explicit form, `/code-review <PR URL or file path>`, is also available to him.